Priya runs a market research team whose Slack channel uses Claude Tag, the Claude agent in Slack. Every week the work touches new trade publications and vendor sites. Her admin has been allowing hosts one by one, and the list never catches up.

Domain entries in Claude Tag allow hosts one at a time, so they suit a short, known list. Priya's channel needs more of the web, and the place to grant that is the environment. An environment is the sandboxed compute configuration that a channel's sessions run in, and it carries its own network access setting.

The admin creates an organization-shared environment with a more permissive network access level. On the channel's page in Claude Tag settings, the admin selects it under **Advanced > Sessions > Environment**. New threads pick up the change. The setting doesn't apply where Claude runs with channel-only access, such as a Slack Connect channel.